**Finding the TypeScript equivalent of a Python session store example**

Someone who stores Claude Agent SDK transcripts in S3 or Redis from Python and wants the matching TypeScript example can find one for both backends. For S3, look in `examples/session-stores/s3/` in the `anthropics/claude-agent-sdk-typescript` repository. For Redis, the TypeScript SDK's reference implementation is named `RedisSessionStore`. These are the implementations that the Python SDK's reference `SessionStore` adapters for S3 and Redis mirror. The Python adapters exist to validate the `SessionStore` interface and are not maintained as production code.